# Case study: giving a new team's code to Claude in Slack

An imagined company, Acme, forms a web team whose members want Claude's help with `acme/web` in Slack. Acme is a Claude Enterprise organization, so it can use the Claude Tag API, which is in beta. The plan is to add the repository to a Claude Tag Bundle from Acme's provisioning pipeline. A Bundle's GitHub access holds wherever the Bundle is attached in Slack, and managing it from Acme's own systems lets Claude work with each team's code there.

**The GitHub side comes first.** Claude gets to repositories through its GitHub App, and the App's installation in a GitHub organization decides which ones it reaches. The engineer confirms that `acme` is a connected GitHub organization and that the installation reaches `acme/web`. A repository that fails either condition can't be added to a Bundle.

**The timing matters next.** On Monday the engineer reads the Bundle's write access list, `repositories`, and sees `acme-labs/*` and `acme/api`. On Tuesday an admin adds `acme/mobile` in claude.ai. On Wednesday the engineer is about to send `repositories=["acme-labs/*", "acme/api", "acme/web"]`. An update removes every repository left out of a list that it sends, so this request would take `acme/mobile` away.

**The fix is a new read.** The engineer reads the Bundle again, finds the admin's entry, and sends `repositories=["acme-labs/*", "acme/api", "acme/mobile", "acme/web"]`. The request omits `read_only_repositories`, so the read-only list stays as it was. A repository added to the write list in claude.ai between that second read and the update would still be removed.